A user who has already screened every document for privilege can get a timeline with no privilege flags on its entries. Such output is described as discovery-ready in posture, yet the work-product marking stays on it. The option that produces this result is posture A, labeled "All sources cleared", offered at the Step 0 privilege gate of the `/chronology` skill in the litigation-legal plugin of Anthropic's claude-for-legal GitHub repository.